Subscribing twice to the same screen share is avoided in the Zoom plugin guide's Windows sample for the Zoom Video SDK by remembering which shares are already active. Before subscribing through the Canvas API, the code looks the share action up and skips it if found:

```cpp
// Prevent duplicate subscriptions
if (activeShares_.find(pShareAction) != activeShares_.end()) {
    return;
}
```

A failed attempt records nothing, since the share action is stored only after success. The container doing this tracking is a `std::map<IZoomVideoSDKShareAction*, bool>` named `activeShares_`.